**We planned a feature in a regular claude.ai chat. Can that chat become part of a Claude Code project, or is it only for coding sessions?**

Both claude.ai chats and cloud sessions can be moved into a project, where they continue as a thread, meaning a separate session doing one piece of the project's work. Open the chat's or session's menu, choose **Move to project**, pick the project, and confirm if you're asked to.

**Move to project** is available on Pro, Max, Ultra, and Team plans if you have Projects, which are in public beta. Enterprise plans don't have it. The thread starts from a copy and the original is archived, with automatic deletion 14 days after the move at the earliest, though some originals aren't deleted automatically.